Marguerite, a data analyst, keeps a text file on her desktop called "paste this first." It holds three paragraphs on how she wants SQL formatted and how charts should be labeled. Each time she asks Claude Code for a query, she copies those paragraphs into the prompt. On days when she forgets, the output comes back in a different style and she redoes the request.

Skills in Claude Code replace that workaround. With a skill, she writes the guidance down once, in a place that Claude Code reads automatically when a request matches. The guidance is then applied consistently every time, with no pasting. In practice, her three paragraphs move out of the desktop file and into a skill's SKILL.md file. The Claude Academy course "Introduction to agent skills" teaches how to create one and how Claude Code matches it to requests.